A Python web app for logging birdwatching sightings needs one function behind its login button for Claude accounts. Its author wants that function to return both the destination and the values to remember.

Step 1 of Sign in with Claude, a beta feature of Claude Platform, follows this pattern. It creates `state`, `nonce`, and a Proof Key for Code Exchange (PKCE) verifier, then hashes the verifier into the challenge:

```python
import secrets
from urllib.parse import urlencode

from authlib.oauth2.rfc7636 import create_s256_code_challenge

AUTH = "https://auth.claude.com"
CLIENT_ID = "clid_01ABcDeFgHiJkLmNoPqRsTuV"
REDIRECT_URI = "https://app.example.com/claude/callback"


def authorization_request() -> dict:
    state = secrets.token_urlsafe(32)
    nonce = secrets.token_urlsafe(32)
    code_verifier = secrets.token_urlsafe(64)
    code_challenge = create_s256_code_challenge(code_verifier)

    query = urlencode(
        {
            "response_type": "code",
            "client_id": CLIENT_ID,
            "redirect_uri": REDIRECT_URI,
            "scope": "openid email",
            "state": state,
            "nonce": nonce,
            "code_challenge": code_challenge,
            "code_challenge_method": "S256",
        }
    )

    return {
        "state": state,
        "nonce": nonce,
        "code_verifier": code_verifier,
        "authorize_url": f"{AUTH}/oauth/authorize?{query}",
    }
```

He calls it on each click, stores the result in the user's session, and answers with a 302 to `authorize_url`. The verifier is kept for the later code exchange and stays out of the query.